# How to continue after `pause_turn` when Resumable Messages is on

Server tools are tools whose calls the Claude API runs. A turn that uses them can stop with `pause_turn`. If the request enabled Resumable Messages (beta, header `resumption-2026-10-08`), use the procedure below. It supersedes the steps that the server tool features describe for the same stop.

**Before you start,** confirm that the model supports the feature: `claude-fable-5-2`, `claude-mythos-5-2`, `claude-fable-5-1`, `claude-mythos-5-1`, `claude-fable-5`, `claude-mythos-5`, `claude-opus-5-6`, `claude-opus-5-5`, `claude-opus-5`, `claude-sonnet-5-6`, `claude-sonnet-5-5`, `claude-sonnet-5`, `claude-haiku-5-5` or `claude-opus-4-8`. Beta use falls under your agreement with Anthropic, for example the Commercial Terms of Service, and the Beta Services section of the Service Specific Terms.

1. **Read `stop_details.resumption`.** A `pause_turn` response includes it. Such a response has no incomplete block to deal with.
2. **Check for a token.** If there is none, follow the Resumable Messages guidance for a response without a token.
3. **Look for a container.** If this or an earlier response of the turn returned a `container` object, take the most recent container ID and include it in the resuming request. Repeat this for every request that resumes the turn.
4. **Resume with the token.**

```json
"resumption": { "type": "enabled", "token": "Er0BCkYIBxgC..." }
```

5. **Let the API finish the pending calls.** On resumption, it runs each server tool call that has no result yet, apart from skipped calls.

For example, if the first response of a turn returns one container ID and the second returns another, the third request sends the second ID.